Kenji uses the Claude Code VS Code extension with VS Code's telemetry setting off. He has heard that he'll get more interruptions while Claude drafts proposals, and he wants to know which commands will stop and which won't.

His setup is among those affected from February 16, 2027, in Claude Code v2.1.348 or later, when permission prompts can replace the auto mode classifier's review in plan mode. In an affected session, he is asked to approve the shell commands that the classifier model would have reviewed. Two groups can still run without a prompt: commands in the built-in read-only set, and commands that an allow rule approves. Adding allow rules for commands he trusts reduces the interruptions.

Entering plan mode from `dontAsk` mode works differently. Claude Code then denies the commands that need approval instead of asking.